**Organization and access, and Identity and access**

Organization and access is the settings page in Claude where an administrator verifies domains for single sign-on (SSO); its address is claude.ai/admin-settings/organization. Claude Console has a counterpart named Identity and access, at platform.claude.com/settings/identity. The Console page is conditional: it appears only if the organization has worked with Sales to enable SSO or has completed a merge proposal.